**Q: In "Check what ran", the workflow the lead agent printed doesn't match the platform's records. Which one do I believe?**

Believe the records. In the knowledge-wiki quickstart (`managed-agents/knowledge-wiki` in anthropics/claude-quickstarts), the lead agent writes the dynamic workflow that builds the wiki. After the run, the "Check what ran" step asks it to print that workflow again and places the reprint next to the Managed Agents platform's records. The reprint is only the lead agent's own account of what it wrote. The quickstart's `skill.md` puts the rule this way: "if it and the records disagree, the records win."